**Q: A colleague told me Advolve grew its revenue tenfold in 2025 and was already running over $100M in ad budgets when Anthropic profiled it. True?**

Not as stated. In Anthropic's case study those two numbers are forecasts, not reported results. Advolve, the digital marketing automation company that uses Claude as its platform's central orchestrator, projected 10x revenue for 2025. It anticipated scaling significantly that year and managing ad budgets exceeding $100M by the end of 2025. The case study does not report whether either target was reached. The outcomes it presents as achieved are different ones: a 90% reduction in operational work time and a 15% increase in customer return on ad spend.